Someone new to Claude and someone with long building experience are both meant to find sessions at their own level, according to Anthropic's description of one of its events. The intended audience is people building with AI, specifically software developers, engineers and technical leaders. The event designed for them is Code with Claude.